The root `.claude/skills` directory of a GitHub repository is a place from which Claude Managed Agents can load skills. Managed Agents runs a persisted agent configuration in sessions, each with its own container as a workspace. When a session starts, skills kept in `.claude/skills` at the top level of the repository are discovered. Loading them from the codebase this way is an alternative to uploading the skills.